Personal data in an AI use case and data protection issues raised by an impact assessment lead to the same place in Anthropic's claude-for-legal repository. The privacy plugin catches the personal data case, while the AI Governance plugin (`ai-governance-legal`) catches the data protection issues that surface during an assessment. Either way, provided the plugin is installed, the work is handed off to `/privacy-legal:pia-generation`. These two routes belong to the plugin triangle, in which the product counsel plugin is the other member.